**Why a working REST API key may fail against an MCP server**

A key that works for a service's REST API may be useless when a Claude Managed Agents agent connects to that same service over MCP (Model Context Protocol). The two interfaces use separate auth systems, so acceptance by one does not carry over to the other. For hosted servers, including `mcp.linear.app` and `mcp.notion.com`, the kind of credential typically needed in the vault, where Managed Agents keeps secrets, is an OAuth bearer token.